Two inputs determine whether Claude calls a function through the Claude API: what the user asked for and how the tool's description presents it. Once Claude chooses to call, its output is a structured call that someone has to execute. When the executor is the developer's application, the function is a client tool; when it is Anthropic, the function is a server tool. This mechanism is called tool use.